Brewers using a batch-tracking app complain that its assistant reports temperatures in Fahrenheit. The developer's first idea is to create a second agent with a corrected prompt and swap the stored ID everywhere. Claude Managed Agents has an update call for this, and it works on the existing agent's ID. The Ruby SDK's `client.beta.agents.update` takes the ID as its first argument, then the agent's `version`, then the fields to change:

```ruby
updated_agent = client.beta.agents.update(
  agent.id,
  version: agent.version,
  system_: "You help brewers log batches. Always use Celsius."
)
puts "New version: #{updated_agent.version}"
```

The prompt keyword is `system_`, with the trailing underscore that the Ruby SDK uses to avoid shadowing `Kernel#system`. Because an agent object is immutable per version, this change produces a new version, whose number is read from `updated_agent.version`. The call belongs in setup code; the recommended alternative is version-controlled agent files synced with `ant apply`.